A build-pipeline agent maintains its own table of which tools were added or removed mid-conversation, purely so it can replay them after each history summary. The maintainers would like to delete that table.

The Claude API can do the bookkeeping. When an on-demand compaction request (beta `compact-2026-09-04`) also carries the `inline-tools-2026-09-15` beta header, the returned `compaction` block includes a `tool_changes` field recording the net tool changes in the summarized messages.

Two conditions make those changes carry over. The block goes back unmodified, so the agent's storage layer must not strip or rewrite fields. And `inline-tools-2026-09-15` is sent on every request that includes the block, alongside the compaction beta header. With both in place, the agent re-declares no tool change. A block that lacks `tool_changes` carries none, and the changes then have to be re-declared.